A marketing coordinator at a recruiting firm has been asked to promote one service in many places: search results, professional feeds, short videos and the usual social apps. Before choosing a tool, Daniel wants to know whether a single one can draft ads for all of them.

"Ads Creation & Copy - Automations.app", a plugin in the Claude marketplace, covers five kinds of ads according to its listing. It drafts Meta Ads for Facebook and Instagram, Google Ads responsive search ads, TikTok Ads, LinkedIn Ads, and YouTube Ads.

Daniel can match his list against those five. For search, the format the listing names is the Google Ads responsive search ad. Professional feeds correspond to LinkedIn Ads, and video to TikTok Ads and YouTube Ads. Facebook and Instagram both fall under Meta Ads. The drafts start from a website URL, an offer, or a brand kit.